While reconciling records for an online furniture store, a developer finds an Access Transparency entry in Claude Platform's signed log that has not shown up on the Activity Feed. Her reconciliation script raises an alert, and she suspects the feed dropped something.

The write order of the Access Transparency transparency log (beta) can explain it. Once an Access Transparency event becomes eligible to appear on the Activity Feed, it is appended to the log first and served on the feed afterward. It enters the log as a leaf, a deterministic serialization of the event's documented fields. Because the log is written ahead of the feed, an entry may briefly exist in the log before the matching event appears, and that gap is not a discrepancy. Her script should allow for the brief lag and recheck before it alerts on an unmatched leaf.